Before each call to an MCP tool, the Claude for Microsoft 365 add-in asks the member for approval. With no tool rule set in the Enterprise Admin Console, nothing else in the add-in checks that call. A member can end the prompts for one server, but the choice extends to every tool the server offers, not just the one being called. The control for this is the server's "Always allow" button, for example "Always allow FactSet tools".